**Q: My Claude apps gateway connection string for RDS ends in `sslmode=verify-full`. Does the image need a cert, and can I fetch it once and reuse it forever?**

It needs the AWS RDS certificate bundle, which serves as the trust anchor when the gateway verifies the database server's certificate chain and hostname. AWS rotates that bundle, so fetch a fresh copy into the build context on every build:

```bash
curl -fL --proto '=https' -o rds-global-bundle.pem \
  https://truststore.pki.rds.amazonaws.com/global/global-bundle.pem
```

A Dockerfile you write yourself also needs two lines, one to copy the bundle and one to trust it:

```dockerfile
COPY rds-global-bundle.pem /etc/claude/rds-global-bundle.pem
ENV NODE_EXTRA_CA_CERTS=/etc/claude/rds-global-bundle.pem
```

These steps come from Anthropic's AWS example, a working example rather than a supported production deployment.